**`chatTabEnabled` and the gateway's startup warnings**

`chatTabEnabled` is one of four settings that Claude Desktop stops accepting on December 17, 2026. Claude Code 2.1.340, released on December 8, 2026, added gateway startup warnings for those four settings. The warnings appeared when the gateway started, and they shipped nine days before the date on which Claude Desktop was due to stop accepting the settings.